The caption generator in a photo-printing shop's checkout races each Claude API call against a hand-built timer, because nobody will wait long for a greeting-card line. Photo-book forewords deserve a little more patience.

The Anthropic TypeScript SDK (`@anthropic-ai/sdk`) has a `timeout` option for this. Without it, requests time out after 10 minutes. The value is in milliseconds and caps each attempt separately, so retries can extend the total wait. It goes on the client as a default or in a call's second argument as an override. One side effect matters: setting `timeout` turns off the SDK's check that refuses long non-streaming requests.

```typescript
const client = new Anthropic({ timeout: 60 * 1000 });

await client.messages.create(
  {
    max_tokens: 1024,
    messages: [{ role: "user", content: "Write a foreword for a travel photo book" }],
    model: "claude-opus-5-6"
  },
  { timeout: 120 * 1000 }
);
```